**Single sign-on checklist: register, list, restart**

Single sign-on for a self-hosted Claude Managed Agents server is configured in this order:

1. Register the server as an API in your OpenID Connect identity provider, with an identifier such as `api://cma-server`, and have clients request tokens for it.
2. Add the provider under `auth.issuers` in the settings file.
3. Restart your servers.

To check the result, call any route that accepts the server API key and send this header:

```
Authorization: Bearer <token>
```

The server logs `auth=oidc`, the issuer's `name`, and `sub=` for each request that a token authenticated.